**Pull request description: stop tidying conversations in our Claude API adapter (Python)**

**Why.** Callers use this adapter with Claude Sonnet 5.6, a model with preserved thinking. On such models, altering the system prompt, tools or an earlier message can invalidate later thinking, so the request fails the prefix check and can return a 400 error. Three of our cleanup steps work against callers.

**Change 1: no more hoisting.** The adapter collected every `role: "system"` entry from `messages` and appended its text to the top-level `system` field. A caller might send this partway through a session:

```json
{
  "role": "system",
  "content": "Plan mode is off. You can edit files."
}
```

Relocating it into `system` makes all thinking already in the conversation invalid. The message now stays at the position where the caller placed it.

**Change 2: the whole `content` array goes back.** We discarded thinking blocks with no visible text as noise. Such a block is complete, since its `signature` carries the reasoning in encrypted form, and the caller has to send it back on the next request. The filter is deleted.

**Change 3: `input_transformations` is returned.** Our response builder copied a fixed set of keys and omitted this array.

```python
def build_reply(upstream: dict) -> dict:
    return dict(upstream)  # content and input_transformations pass through as received
```

**How it was tested.** The multi-turn suite now sets `prefix_mismatch_behavior` to `"error"`. With that value, every model with preserved thinking reports a prefix mismatch as an error, so any remaining rewrite fails the suite whichever of those models a test targets.